Get Bundle Credential is the endpoint in Anthropic's beta organization API that retrieves a single credential of a Claude Tag Bundle:

```
GET /v1/organizations/claude_tag/bundles/{bundle_id}/credentials/{credential_id}
```

The path names both the Bundle, in `{bundle_id}`, and the credential, in `{credential_id}`. The response does not include the credential's secret.